Ship Wi-Fi fails often, and a cruise line's concierge app loses Claude's streamed reply mid-sentence several times a day. Its current remedy is to upload the entire chat again after every drop.

There is a smaller first step. The app uses message threads, a Messages API beta (header `message-threads-2026-08-12`) where a continue request sends only new messages plus the previous response's `id`. When a continue stream drops before the `message_stop` event, recover in this order:

1. Send the same continue request again, with the same messages and the same `previous_message_id`.
2. If the retry returns a 400 `thread_already_continued` or `thread_continue_in_flight`, replay: send the full conversation from your own copy, with `system` and `tools`, under `"thread": {"type": "create"}`.

Those two errors come before the model runs, so a rejected retry uses no tokens and leaves the thread unchanged.